# Worked example: from a `cost_report` bucket to a CSV row

This example traces one result from the Cost API, part of the Usage & Cost Admin API for Claude API spending, through the Python logic of the Claude Cookbook's `export_costs_to_csv` function. The values are illustrative.

The function is called with `days_back=14` in place of its default of 30. Its range therefore ends at today's midnight UTC and begins 14 days before that.

A `cost_report` response has a `data` array whose items are time buckets. Suppose that one bucket looks like this:

```python
bucket = {
    "starting_at": "2025-03-04T00:00:00Z",
    "results": [
        {
            "amount": "1250",
            "currency": "USD",
            "workspace_id": "<workspace id>",
            "description": "<cost description>",
        }
    ],
}
```

**Date.** Slicing the first 10 characters of `starting_at` yields `2025-03-04`.

**Amount.** Here the value arrived as a string, though the code must accept a number too. The string branch converts it with `float`, giving 1250.0. Had the conversion failed with `ValueError` or `TypeError`, the amount would have become 0. Dividing by 100 gives 12.5 US dollars.

```python
date = bucket["starting_at"][:10]
for result in bucket["results"]:
    amount = result.get("amount", 0)
    if isinstance(amount, str):
        try:
            amount = float(amount)
        except (ValueError, TypeError):
            amount = 0
    rows.append(
        {
            "date": date,
            "workspace_id": result.get("workspace_id", ""),
            "description": result.get("description", ""),
            "currency": result.get("currency", "USD"),
            "amount_usd": amount / 100,
        }
    )
```

**Row.** The dict's keys are the export's five columns, in order: `date`, `workspace_id`, `description`, `currency`, `amount_usd`. This result supplies its own currency. A result lacking one would be recorded as `"USD"`. A bucket with several entries in `results` produces several rows sharing the same date.